The catalog tools at a regional museum run as Model Context Protocol (MCP) servers on the office network, where nothing on the public internet can reach them. To let Claude answer questions about the collection, a developer has been exporting records by hand every week and pasting them into prompts.

An MCP tunnel on Claude Platform replaces that export. The tunnel connects a workspace to private MCP servers, so Claude Managed Agents or the Messages API can call the museum's tools while they keep running inside the network. Each exposed server receives a hostname under the tunnel domain, which the developer attaches to an agent in the Claude Console or passes to the Messages API through the MCP connector.

MCP tunnels are a research preview on the Claude API, offered "as-is" with no uptime, support or continuity commitment.